**From coding to customer service and knowledge management**

Customer service and internal knowledge management are the two areas into which customers of one Claude-powered coding assistant often extend their usage. According to Anthropic's case study, the expansion follows after those customers have seen the value in coding, and it leaves the product "stickier" inside their organizations. The product showing this pattern is Tabnine.